In a notes app, Aisha keeps a long prompt that she pastes into Claude.ai each Monday to produce her nonprofit's grant-project status report. It lists the channels to search, the columns to fill and the formatting she likes, and she sometimes pastes an outdated copy by mistake.

A custom Skill fits a recurring report like hers. Aisha can create a Skill for generating status reports that embeds all the steps involved in the process, so the workflow no longer depends on the text in her notes app.

Once created, the Skill can be used anywhere in Claude. Aisha references its name or its description, and that triggers Claude to run the workflow automatically. If she names it "weekly grant status," her Monday request can be a short line that mentions that name.